**Q: Can I limit Claude Code's prompt history search to the project I'm in, or even just this session?**

You can in fullscreen rendering. There, `Ctrl+R` opens a search dialog in place of the inline search, and `Ctrl+S` cycles its scope through session, project and everywhere. The action behind that key is `historySearch:cycleScope` in the `HistorySearch` context of `~/.claude/keybindings.json`.

Once the match you want is highlighted, press `Enter` or `Tab` to place it in the prompt input, or press `Esc` to cancel.

`historySearch:cycleScope` has no effect in the classic renderer, whose inline search covers prompts from all projects.